Yoti's Digital ID app is one of the accepted ways to verify age for Claude, Anthropic's consumer product. It applies to a user who already has the Yoti app: that person shares a verified "over 18" attribute from the app to confirm being 18 or over. As with Claude's other age verification methods, available options may vary.